Store managers reading reports from a sales-analysis agent had to scroll to find the answer. The developer imposed terse shorthand, and the reports became hard to follow. For Claude Fable 5, this brevity prompt addresses both complaints:

```text
Lead with the outcome. Your first sentence after finishing should answer "what happened" or "what did you find": the thing the user would ask for if they said "just give me the TLDR." Supporting detail and reasoning come after. Being readable and being concise are different things, and readability matters more.

The way to keep output short is to be selective about what you include (drop details that don't change what the reader would do next), not to compress the writing into fragments, abbreviations, arrow chains like A → B → fails, or jargon.
```

The first paragraph puts the finding in the opening sentence and ranks readability above concision. The second tells Claude Fable 5 to shorten a report by leaving out details that would not affect a manager's next step, while keeping what remains uncompressed.